After testing a trivia-writing agent, a quiz-app developer only wants to see what she asked and what it answered. Her workaround has been to save the session's events and delete everything around the text by hand.

Once the agent has replied, the `ant` CLI can print a Claude Managed Agents conversation as plain text:

```bash
ant beta:sessions:events list \
  --session-id session_01JZCh78XvmxJjiXVy3oSi7K \
  --type user.message \
  --type agent.message \
  --transform 'content.0.text' \
  --raw-output \
  --format auto
```

Each `--type` names one event type to list, so the two flags together select both sides of the exchange. `--transform 'content.0.text'` picks the text of each message's first block, and `--raw-output` prints that text without quotes. `--format auto` overrides the interactive explorer that list commands open by default in a terminal.